Hana, a platform engineer, wants a review routine from an installable Claude Code add-on to run in GitHub Actions. Her first idea was to copy the add-on's files by hand into each repository, which means updating every copy later.

The Claude Code GitHub Action can install the plugin itself. Give `plugin_marketplaces` the marketplace's Git URL, name the plugin in `plugins`, and then call the skill in `prompt` with its namespaced form, `/plugin-name:skill-name`. The plugin name goes before the colon and the skill name after it. For the `code-review` plugin, whose skill is also named `code-review`, the step looks like this:

```yaml
- uses: anthropics/claude-code-action@v1
  with:
    anthropic_api_key: ${{ secrets.ANTHROPIC_API_KEY }}
    plugin_marketplaces: "https://github.com/anthropics/claude-plugins-official.git"
    plugins: "code-review@claude-plugins-official"
    prompt: "/code-review:code-review --comment ${{ github.repository }}/pull/${{ github.event.pull_request.number }}"
    claude_args: '--allowedTools "mcp__github_inline_comment__create_inline_comment"'
```